**The cap on progress-update reminders**

A reminder cap limits how many times an application on the Claude API asks a quiet agent for an update. In the beta quiet-agent reminder pattern, each reminder is a system message appended after tool results. If the turn stays quiet, the application should stop after two or three. The reason is that Claude Sonnet 5.5 can read frequent text after tool results as a prompt injection. Anthropic's Python example sets the cap with `MAX_REMINDERS = 3`.